The event page for Code with Claude Tokyo, Anthropic's developer event scheduled for 10 June 2026, listed three topic areas: Research, Claude Platform and Claude Code. Research is described as covering "what today's models can do and where they're headed." Its presenters are the Anthropic researchers and engineers who are building those models.